An e-commerce team has a helper function that adds `strict: true` and sample inputs to every tool, and it forces a specific tool on the first turn. After they add browser control to their catalog-audit bot, requests start failing with `invalid_request_error`.

The browser entry, `browser_toolset_20260801`, is a client toolset, a single entry that declares Anthropic-defined member tools. On such entries, including `computer_toolset_20260801`, the Claude API rejects:

- `strict: true`
- `input_examples`
- a code execution caller in `allowed_callers`, so programmatic tool calling is unavailable and only `["direct"]` is accepted
- a `tool_choice` of type `tool` that names the toolset or one of its members

The team makes the helper skip toolset entries when adding those properties. For `tool_choice`, they stop naming a browser member and use type `auto`, `any` or `none`.